Priya has just taken over platform engineering at a logistics company. She wants her Terraform code to show which non-human accounts exist in the company's Anthropic organization, without copying names by hand.

The Anthropic Terraform provider, which is in public beta, includes a data source named `anthropic_service_accounts`. It returns service accounts in a list attribute called `items`. That list is read-only, so Priya's configuration can read it but cannot set it.

```hcl
data "anthropic_service_accounts" "all" {}

output "service_accounts" {
  value = data.anthropic_service_accounts.all.items
}
```

`terraform init` installs the provider from the Terraform Registry for any configuration that uses `source = "anthropics/anthropic"`. That is the only official address. A provider runs with access to her Anthropic credentials, and one installed from any other address could read them. Because the provider is beta software, breaking changes may require her to update the configuration later.